**Q: I've been handed the job of replacing our Claude Enterprise MCP tunnel, the one marked "This is a beta tunnel." What order do things go in?**

That tunnel can't be upgraded in place, so the replacement runs in seven steps:

1. Set up a new tunnel next to the old install, through the test tool call.
2. Have an Owner add the new connectors, since the new domain gives each one a new URL.
3. Ask members to connect again using the new connectors.
4. Have an Owner remove the old connectors once members have connected.
5. Stop each install of the old tunnel.
6. Have an Owner archive the old tunnel, which is permanent.
7. Delete the old credentials for each old install.

The old tunnel must keep working during the move, including its certificate renewal.